A team that needs Claude's answers by a fixed deadline, such as a report due tomorrow afternoon, has to know the longest that asynchronous processing can take. The upper bound is 24 hours, although most batches are done within 1 hour. Submitting at least a day ahead covers the whole processing window. Both figures describe Claude Platform's Message Batches API, the endpoint at `POST /v1/messages/batches` that runs Messages API requests asynchronously.